`fill_fillable_fields.py` is the last script in the fillable-form workflow of the research-agent demo's pdf skill, in anthropics/claude-agent-sdk-demos. It takes the input PDF and a `field_values.json` file of values to enter, and it creates the filled-in PDF:

```
python scripts/fill_fillable_fields.py <input pdf> <field_values.json> <output pdf>
```

The script also verifies that the field IDs and values provided are valid. If it prints error messages, the skill's FORMS.md instructs Claude to correct the appropriate fields and try again.